`auto_pager()`, chained onto `events.list(&session.id)`, is how the Rust SDK reads back the events of a Claude Managed Agents (beta) session. The `events` handle comes from `client.beta().sessions().events()`, and methods under `client.beta()` add their beta header themselves. Events that a dropped stream never delivered are part of this history.

```rust
let events = client.beta().sessions().events();
let history = events.list(&session.id).auto_pager();
```

Events that you processed before the drop appear there too, so compare IDs and skip the ones already handled.